How much would it cost to time two versions of a sports recap writer against each other? The editor wants a dollar figure before agreeing, and the engineer has nothing but a guess.

A Claude API latency test can be priced before any request is sent, from two inputs. The first is token counts, taken from the application's logs (the `usage` objects recorded per call) or worked out from its code. Reading either one is unbilled. The second is the current published pricing for the model the recap writer calls, fetched before any dollar figure is stated. Combining them over the requests the test will make gives the expected cost. A figure labeled "estimated" is an acceptable first answer. The editor approves that amount before the run, and without approval nothing billed runs. If the pricing page can't be fetched, the engineer says so.